**Actions that are off the table mid-iteration**

An agent improving a Claude-powered app against an eval might be tempted to open a test-case transcript to explain a flat score, drop an awkward case, or spend past the agreed budget. Opening test transcripts is never allowed, since reading is limited to the train split. Altering the eval set or the budget requires going back to the user first. Both rules apply without exception across each four-step round of analyze, apply, run and record, the cycle known as the hill-climbing loop.